**`workflow_run` events and session deletion**

`workflow_run` events do not report the end of a session's runs after that Claude Managed Agents (beta) session has been successfully deleted. A delete issued while a workflow run is open might succeed in this way, or it might return a 400 error even though the session is `idle`. Deal with the runs beforehand: wait until each has ended, or send a `user.message` asking the agent to stop them. Delete once the session is `idle`.